**I heard the Claude API has a fast mode. How do I switch it on for Sonnet 5.5 in Python?**

Fast mode isn't available there. Of Claude Opus 5.5, Claude Sonnet 5.5 and Claude Haiku 5.5, only Opus 5.5 supports fast mode, the setting that speeds up output. It is a beta, so the request needs two things: the parameter `speed` set to `"fast"` and the beta name `fast-mode-2026-02-01`. With the Anthropic Python SDK, a streamed Opus 5.5 request looks like this:

```python
import anthropic

client = anthropic.Anthropic()

with client.beta.messages.stream(
    model="claude-opus-5-5",
    max_tokens=16_000,
    speed="fast",
    betas=["fast-mode-2026-02-01"],
    messages=[{"role": "user", "content": "Summarize this call."}],
) as stream:
    message = stream.get_final_message()
```

At the list prices of October 16, 2026, fast mode doubles every token rate.